**Registering the event subscription URL for a Rivet app**

Setting up the event subscription for a Rivet Team Chat app involves configuration in the Marketplace as well as code. The Zoom plugin's getting-started pattern, published in Anthropic's knowledge-work-plugins repository, lists this as the first of its required wiring steps: add the app's endpoint URL to the event subscription, and end that URL with a specific path. The path it names is `/zoom/events`.